**I've been assuming that if my Claude Code plugin hook can't return an answer, the action just goes ahead. Is that right?**

That assumption is out of date. Claude Code 2.1.299 (October 14, 2026) made plugin hooks fail closed, meaning that a failure to consult the hook results in a refusal. The rule applies to actions that a plugin hook can block, and it covers two situations: the hook cannot be handed the action, or the hook cannot hand back its answer. In either one, Claude Code refuses the action and doesn't let it through.

When the action is a tool that already ran, Claude Code withholds the tool's result instead.